**Q: Every new session my Claude research agent starts from zero, which is painful after it did so much reading yesterday. How can it pick up where it stopped?**

Give it persistent memory. The Claude Cookbook on context engineering (published March 20, 2026) shows how to persist agent knowledge across sessions by implementing a file-backed memory handler. You write the handler, and the model drives it itself. With that in place, a second session picks up where the first left off.

You still have a say in the content: a developer can guide what the agent writes to `/memories`. The first-party feature for this strategy in Anthropic's API is the memory tool, which supports structured note-taking in external storage so that findings don't have to stay in active context.